**Q: I understood that Claude on Vertex AI accepts images up to 8000 pixels on a side. I plan to send five 4000px product photos in one request for comparison, so I should be well under the limit, right?**

No, those photos are too large for that request. The 8000px figure applies only when a request sends one image. According to the Claude Academy course on Claude with Google Cloud's Vertex AI, the maximum height or width is 8000px for a single image and 2000px when a request sends multiple images. Your five-photo request falls under the 2000px limit, so resize each photo until neither its height nor its width exceeds 2000px. A 4000px photo sent as the only image in a request stays within the 8000px limit.